Developers whose applications still called Claude Sonnet 4 or Claude Opus 4 needed a replacement once those models were retired from the Claude API, since such requests return an error. Anthropic's retirement notice of June 15, 2026 pointed them to a pair of models, stating: "We recommend Claude Sonnet 4.6 and Claude Opus 4.8."